Thousands of small requests make a furniture maker's first import of Claude events crawl. The developer never set a page size and asks how large one response can be, and in what order rows will arrive.

On the Compliance API Activity Feed, `limit` caps the number of activities in each response. It defaults to 100 and goes up to 5,000, so a bulk import can request far bigger pages:

```bash
curl --fail-with-body -sS \
  "https://api.anthropic.com/v1/compliance/activities?limit=5000" \
  -H "x-api-key: $ANTHROPIC_COMPLIANCE_ACCESS_KEY" \
  -H "anthropic-version: 2026-10-21"
```

The value is a ceiling: a page can hold fewer activities while the response's `has_more` is still `true`. Rows come newest first, and when several activities have an identical `created_at`, the activity ID breaks the tie. More than 5,000 activities always takes several pages.